`evaluate_end_to_end` is the Python function that scores final answers in the Claude Cookbook guide "Retrieval augmented generation" (July 2, 2024). For the basic RAG pipeline it is called this way:

```python
e2e_accuracy, e2e_results = evaluate_end_to_end(answer_query_base, db, eval_data)
```

In the recorded run, with Claude 3 Haiku generating and Claude 3.5 Sonnet judging, it worked through a set of 100 questions at roughly 5 to 6 seconds each and reported a running accuracy of 0.70 after the first 10. Absolute values will differ on current models, and a full run may hit rate limits depending on usage tier.